**Q: Need workflows off in Claude Code. Env var or setting?**

Either one works. The environment variable is `CLAUDE_CODE_DISABLE_WORKFLOWS`, and giving it the value `1` disables Claude Code's workflows feature. The `disableWorkflows` setting is equivalent, so pick whichever suits how you manage configuration. For a single terminal session on macOS, Linux or WSL, export the variable before starting Claude Code:

```bash
export CLAUDE_CODE_DISABLE_WORKFLOWS=1
claude
```

On Windows CMD, the matching line is `set CLAUDE_CODE_DISABLE_WORKFLOWS=1`. A value set in the shell this way ends with that terminal session, so add the `export` line to your shell profile, or run `setx CLAUDE_CODE_DISABLE_WORKFLOWS "1"` on Windows, if you want it to persist.